**Rewriting turn 4 of a ten-turn Claude Sonnet 5.5 chat**

Turn 4 needs a correction, and turns 4 through 10 contain `thinking` blocks. Normally a harness could let `drop_block` discard the blocks invalidated by the edit, but one Claude Sonnet 5.5 configuration lacks that option. There the client strips the thinking blocks from turn 4 onward itself, or skips the rewrite and only appends. The configuration is thinking type `"between_tools"`, which stands in for `"disabled"` on this model; the Claude API answers it with a 400 when `block_binding` is also sent.